# Postmortem: an Admin API key that couldn't read Access Transparency events

**Background.** Access Transparency reports each view of covered content by an Anthropic employee as an `anthropic_access` activity on the Compliance API Activity Feed. In this example, a team had Access Transparency enabled but the Compliance API off. They turned the Compliance API on and pointed an export script at the feed, using an Admin API key from months earlier.

**What went wrong.** The script couldn't read the feed. An Admin API key has to be created after the Compliance API is turned on, and a key created earlier can't read the feed.

**Fix.** Two credentials work: a Compliance Access Key, or an Admin API key created once the Compliance API is on. The team chose the Compliance Access Key and filtered by activity type with `activity_types[]`:

```bash
curl --fail-with-body -sS -G \
  "https://api.anthropic.com/v1/compliance/activities" \
  --data-urlencode "activity_types[]=anthropic_access" \
  --data-urlencode "limit=50" \
  -H "x-api-key: $ANTHROPIC_COMPLIANCE_ACCESS_KEY" \
  -H "anthropic-version: 2026-10-21"
```

**Impact.** No events were lost. Anthropic records Access Transparency events even while the Compliance API is off. Having it off blocks access to the events, not their recording, and the feed returns them once it is back on.

**Follow-up.** The export script needs no special handling for this activity type. Pagination, the date-range filters `created_at.gte` and `created_at.lt`, and the response envelope fields `has_more`, `first_id`, and `last_id` are the same as for the rest of the Activity Feed.